A team moving an agent from Claude Opus 4.5 to the next Opus version may notice that a thinking budget plus the `interleaved-thinking-2025-05-14` beta header no longer gives thinking between tool calls. On Claude Opus 4.5 (deprecated on Anthropic-operated platforms), that pairing works. Its successor still accepts manual extended thinking with `budget_tokens`, yet it interleaves only when the Claude API request uses adaptive thinking. Setting `thinking: {"type": "adaptive"}` is therefore the way to get interleaved thinking on Claude Opus 4.6.